The `workspace_id` filter on the Claude Admin API's API key list never returns keys scoped to the organization, whichever workspace ID it holds. Given the default workspace's ID, it returns only keys scoped to the default workspace. Without the filter, the list includes every Developer API key that the calling credential can list, and organization-scoped keys are among them. In Python:

```python
client = anthropic.Anthropic()

# No workspace_id, so organization-scoped keys are included
api_keys = client.organization.api_keys.list(limit=10)
```